A support-ticket triage bot switches reasoning off for easy tickets and on for hard ones. After its developer moves it to Claude Opus 5.5, both paths fail with a 400 error.

Thinking can't be disabled on Claude Opus 5.5 (`claude-opus-5-5`), because its adaptive thinking is always on. Both of these request settings return a 400 error on this model:

```
thinking: {"type": "disabled"}
thinking: {"type": "enabled", ...}
```

Swapping one for the other doesn't help. The correct request omits the `thinking` field completely.

The bot can still treat easy and hard tickets differently. On Claude Opus 5.5, the effort parameter controls thinking depth, so the branch that used to toggle `thinking` should choose an effort level instead. Password-reset tickets can get a lower effort and tangled billing disputes a higher one, with no `thinking` field in either request.